Zapier for Sales, a plugin on the Claude marketplace, offers two ways to carry out its tasks. A user can do a task once from a chat, or set it up as an automation that runs for every new lead or booked meeting. The listing puts it this way: "Do it once from a chat or as an automation for every new lead or booked meeting."